**A caregiver's folder full of CT slices**

Mirela builds an organizer for families looking after older relatives. Users store appointment notes and pictures, and some upload CT images from a hospital visit. They ask for a button that explains what the scan shows, and she considers wiring it to Claude Opus 5.6 on the Claude API.

The vision feature has a clear boundary in healthcare. Claude, including Claude Opus 5.6, can analyze general medical images, but it is not designed to interpret complex diagnostic scans such as CTs or MRIs. Its output should not be considered a substitute for professional medical advice or diagnosis.

So Mirela leaves CT and MRI uploads out of the button and directs users to their clinician for those. Where the app does send a general medical image to Claude, the reply is labeled as information to discuss with a professional.